**Decision guide: following changes in a Linear workspace**

The Linear GraphQL API reference in the `linear-api` skill of Anthropic's claude-tag-plugins repository describes several mechanisms that suit different needs.

**Do you want Linear to call your server?** Use a webhook. Check first that the kind of record you care about is among the ten `resourceTypes` values that `webhookCreate` accepts: `Issue`, `Comment`, `Project`, `Cycle`, `IssueLabel`, `Reaction`, `ProjectUpdate`, `Document`, `Attachment` and `User`. Your endpoint must handle `POST` requests whose JSON body has these keys:

```
{ action, type, actor, data, updatedFrom, url, createdAt, organizationId, webhookId, webhookTimestamp }
```

It also needs access to the raw request body and to the `secret` given to the webhook. The `Linear-Signature` header is the HMAC-SHA256 of that raw body under the `secret`, written in hex, and checking it is how a delivery is verified.

**Are you replicating Linear data incrementally?** Linear mutations return a `lastSyncId`, which can be used with Linear's sync APIs for incremental replication.

**Are you making a single change?** Ignore `lastSyncId`. For a one-off call, check the mutation's `success` field, as the reference says to do for every mutation.

**Do you only need the authenticated user's inbox?** Query `notifications(filter, first)`, which returns it.